**I'm drafting our internal chargeback policy for Claude Enterprise. Is there spend that will never land on any department's project?**

Yes, so the policy should say who absorbs it. Usage and Cost Analytics API reports by project and project tag list some cost under no project, shown with a `null` project. One example is Research: part of the cost of each claude.ai Research run is reported without a project. Another is history: most usage from before reporting by project became available to your organization has no project either. Those are examples rather than a full list, so treat the no-project row as an expected line and decide how to allocate it before you bill anyone. These groupings are in beta and require a Claude Enterprise organization with access to project tags.